# Questions from setting up Claude Code on a Windows machine

**Does Claude Code use the certificates in my operating system's trust store?**
That depends on the runtime. `CLAUDE_CODE_CERT_STORE` lists CA certificate sources for TLS connections, separated by commas, and defaults to `bundled,system`. Claude Code ships the Mozilla CA set, which is what `bundled` names. The `system` entry refers to the OS trust store and is read only where `tls.getCACertificates` exists, meaning the native binary or an npm install on Node 22.15 or later.

**How do I supply a client certificate for mTLS authentication?**
Two path variables do it: `CLAUDE_CODE_CLIENT_CERT` for the certificate file and `CLAUDE_CODE_CLIENT_KEY` for the private key file. An encrypted key's passphrase goes in `CLAUDE_CODE_CLIENT_KEY_PASSPHRASE`, which is optional.

```powershell
$env:CLAUDE_CODE_CLIENT_CERT = "C:\certs\client.crt"
$env:CLAUDE_CODE_CLIENT_KEY = "C:\certs\client.key"
claude
```

**Why does Backspace act differently here than on my Mac?**
On macOS and Linux, Claude Code reads the `0x08` byte (`^H`) as plain Backspace. Windows defaults to Ctrl+Backspace, with exceptions when `TERM_PROGRAM` is `mintty` or `TERM` is `cygwin`. `CLAUDE_CODE_BS_AS_CTRL_BACKSPACE` replaces that default: `0` means plain Backspace and `1` means Ctrl+Backspace. Use `0` if the key is removing whole words. To keep it for every session from CMD, run the line below and open a new terminal.

```batch
setx CLAUDE_CODE_BS_AS_CTRL_BACKSPACE "0"
```

**Can I control how much the debug log records?**
`CLAUDE_CODE_DEBUG_LOG_LEVEL` sets the minimum level written to the debug log file. It accepts `verbose`, `debug`, `info`, `warn`, and `error`, with `debug` as the default. Raising it to `error` reduces noise, and `verbose` brings in high-volume diagnostics like the full output of status line commands.